To label one Anthropic Python SDK call with an end user's opaque ID, attach OpenTelemetry baggage (key-value pairs sent in the `baggage` header) before the request and detach it afterward, even if the request raises. A `try`/`finally` block handles the cleanup, and the entry itself comes from `baggage.set_baggage("user.id", ...)`:

```python
from anthropic import Anthropic
from opentelemetry import baggage, context

client = Anthropic()
token = context.attach(baggage.set_baggage("user.id", "4f2a"))
try:
    reply = client.messages.create(
        model="claude-opus-5-6",
        max_tokens=1024,
        messages=[{"role": "user", "content": "Summarize my order"}],
    )
finally:
    context.detach(token)
```